**Q: What does Voyage AI sell, in broad strokes? I only know the name.**

Voyage AI by MongoDB makes two kinds of product: embedding models and rerankers. Embedding models convert content into vectors for measuring semantic similarity. Rerankers accept a query plus a list of documents and return the documents ranked by relevance.

The embedding side includes four categories:

- General-purpose, such as `voyage-4`
- Multimodal, such as `voyage-multimodal-3.5`, which handles interleaved text, images, and videos
- Contextualized, such as `voyage-context-4`, whose chunk-level vectors capture full document context
- Domain-specific, such as `voyage-finance-2` and `voyage-law-2`

Claude Platform developers often meet the name because Anthropic has no embedding model and uses Voyage AI as the example provider in its embeddings guide.